**Getting Claude Code developers signed in through SSO for the first time**

An administrator who wants developers to reach models with corporate single sign-on, not personal API keys, can get a working setup in a handful of moves. An OAuth client goes into the identity provider, a Postgres database is provisioned, and a config file named `gateway.yaml` is written. Docker Compose then starts the server beside Postgres, and sign-in is checked from start to finish. That sequence is the Claude apps gateway quickstart for Claude Code. It is written for Amazon Bedrock; teams using another provider replace the `upstreams` block.